`confidenceFromSignals` supplies the `confidence` value of a routing decision in the example `zoom-general` router of the partner-built Zoom plugin in anthropics/knowledge-work-plugins. It counts how many of the boolean keyword signals are true and maps that count to a fixed score: 0.9 for four or more, 0.78 for two or three, 0.65 for exactly one, and 0.5 when none is set.

```ts
function confidenceFromSignals(s: Signals): number {
  const hits = Object.values(s).filter(Boolean).length;
  if (hits >= 4) return 0.9;
  if (hits >= 2) return 0.78;
  if (hits === 1) return 0.65;
  return 0.5;
}
```